An owner may want payroll preparation to draw on a tool that is not among the tested connectors, or one that has not been connected yet. The route is to look in the connector directory first and to go through Zapier otherwise, with no hand-built integration against a raw API. After that, the new tool acts as an optional connector and the usual approval gates still apply. In the payroll-prep skill of Anthropic's small-business plugin, Claude offers this route as `build-connector`.